`tool_call_messages` is the filtered list at the center of a Python SDK check for parallel tool use on the Claude API. It keeps the Message objects from `client.messages.create` that contain a `tool_use` block. Their blocks are summed and divided by the list's length, with 0.0 used when the list is empty. A result above 1.0 is expected if parallel calls are working.

```python
messages = []  # Message objects returned by client.messages.create across your run

tool_call_messages = [
    msg for msg in messages if any(block.type == "tool_use" for block in msg.content)
]
total_tool_calls = sum(
    len([block for block in msg.content if block.type == "tool_use"])
    for msg in tool_call_messages
)
avg_tools_per_message = (
    total_tool_calls / len(tool_call_messages) if tool_call_messages else 0.0
)
```